**Q: After streaming with the Python SDK helper, my final message ends in a `tool_use` block with half its `input` missing. How does that happen with strict tools?**

Check the message's stop reason. On models later than Claude 5.5, a response can end with `schema_enforcement_failed` when a strict tool call (a call to a tool set to `strict: true`) doesn't match its schema. On a stream, that call's block can stay open. As a result, a stream helper in the Python or TypeScript SDK can give you a final message that ends with a `tool_use` block whose `input` is incomplete.

A `tool_use` block is therefore not enough reason to run a tool. Parse a strict tool's input only when `stop_reason` is `tool_use`. Otherwise, at `schema_enforcement_failed`, discard the response and resend.